Clicking "Write my toast" on a speech-writing site queues a job. One worker sends the request to the agent, and a second process starts listening a moment later. The first toast never types out; it appears in one piece.

Timing explains it. Event deltas, the beta live-preview feature of Claude Managed Agents (header `managed-agents-2026-04-01`), go only to an opted-in connection while it is open. A connection opened after a model request started receives no deltas for that in-flight event, and missed deltas cannot be re-requested. The complete, buffered `agent.message` still arrives.

The stream has to be open before the message is sent. In the Python SDK:

```python
with client.beta.sessions.events.stream(
    session.id, event_deltas=["agent.message"]
) as stream:
    client.beta.sessions.events.send(
        session.id,
        events=[
            {
                "type": "user.message",
                "content": [{"type": "text", "text": "Write a retirement toast."}],
            },
        ],
    )
    for event in stream:
        if event.type == "event_delta":
            print(event.delta.content.text, end="")
        elif event.type == "session.status_idle":
            break
```